A Bash command that sets a variable and would run outside the sandbox could trigger a question in Claude Code, or an outright refusal under `claude -p`, starting December 16, 2026. This happened only for shells that read a startup file on every command, with `.zshenv` as an example. The behavior was a change to sandboxed sessions delivered in Claude Code 2.1.349.